**Advertising `io.modelcontextprotocol/files` in `server/discover`**

`io.modelcontextprotocol/files` is the experimental MCP extension for file transfers between Claude and a connector. A server advertises it under `capabilities.extensions` in its `server/discover` response. The value is `{ "upload": {} }` for a server that takes uploads and `{}` for one that only returns files. `download` is a client setting and is left out. This response, with its other members omitted, comes from a server that takes uploads:

```json
{
  "supportedVersions": ["2026-07-28"],
  "capabilities": {
    "extensions": {
      "io.modelcontextprotocol/files": { "upload": {} }
    }
  }
}
```